A media buyer at an agency owes a client two documents: the results of one summer promotion and a look at all paid advertising. She wants to know which figures belong in each.

The `performance-report` skill in Anthropic's Marketing plugin (knowledge-work-plugins repository) lists metrics by report type. A campaign report covers impressions and reach, click-through rate (CTR), conversion rate, cost per acquisition (CPA), return on ad spend (ROAS) or ROI, and total conversions, signups or leads.

A paid channel report covers spend, impressions and clicks, CTR, CPC and CPM, conversions and CPA, and ROAS. The two lists share CTR, CPA and ROAS. Spend, CPC and CPM appear only in the paid channel list, while reach and conversion rate appear only in the campaign list.